A developer on a code-review bot brought his existing vault credentials, skills and a deployment into Terraform. Reading the file produced by `terraform plan -generate-config-out=generated.tf`, he finds no secret values and none of his skills' files, and suspects the import broke.

Nothing broke. The Anthropic Terraform provider can't import secrets or skill files, so he has to supply both in `generated.tf`.

Secrets belong in write-only arguments, which are recognisable by names ending in `_wo`. Vault credentials have such arguments, and so does a deployment's GitHub repository. Skill files belong in the `file` blocks of each skill.

With those values filled in, he runs `terraform plan` to check the outcome and `terraform apply` to finish importing.